A `thread_id` identifies one session thread in Claude Managed Agents (beta). Session threads exist in multiagent sessions, where each is the event stream kept for a subagent. The ID is nested under its session in the URL, so addressing a thread requires the `session_id` as well. A paginated list of a session's threads comes from ListThreads.

```
GET /v1/sessions/{session_id}/threads
GET /v1/sessions/{session_id}/threads/{thread_id}
```